**Letting a TypeScript agent know it has Slack, GitHub, and Jira tools**

An agent built with the TypeScript Claude Agent SDK may have Slack, GitHub, and Jira tools whose definitions are deferred by tool search until it looks for them. One sentence naming those categories gives the agent context for its searches. Append that sentence to the `claude_code` preset prompt, leaving the preset text in place, through the `systemPrompt` option of `query()`:

```typescript
options: {
  systemPrompt: {
    type: "preset",
    preset: "claude_code",
    append: "You can search for tools to interact with Slack, GitHub, and Jira."
  }
}
```